Triggering an Agent Skill on Claude Platform brings its main instructions into Claude's context window, and those instructions cost fewer than 5k tokens. A Skill that no request has matched does not incur this cost, because the load happens only at the trigger. The content in question is the body of the Skill's `SKILL.md` file, which holds instructions and guidance. Among the Skill's loading stages, it is the one named Level 2: Instructions.